**Pairing session: bringing up a replacement MCP tunnel through Argo CD**

Two engineers are recovering from an MCP tunnel compromise in Claude Enterprise. The old tunnel is archived and was not a beta tunnel, automated sync is off, the stack is stopped and the Secrets of the `mcp-tunnel` install have been deleted.

**Ren:** `kubectl -n mcp-tunnel get pods,secrets` still shows some pods.

**Dalia:** Renewal pods can stay on Argo CD. Nothing else from the install should be listed. What else is there?

**Ren:** A failed setup Job.

**Dalia:** Remove it with its objects:

```bash
kubectl delete job,sa,role,rolebinding,netpol -n mcp-tunnel \
  --field-selector metadata.name=mcp-tunnel-setup
```

If one object hangs around, take off its `argocd.argoproj.io/hook-finalizer` finalizer, for example with `kubectl edit`.

**Ren:** Does the Application need a new name?

**Dalia:** Keep the name. Reusing it is safe because its stack is stopped. If we weren't reusing the Application, we would have to delete it, since automated sync brings the Deployment back.

**Ren:** The Owner has created the new tunnel. Where do its values go?

**Dalia:** In the Application. Change `tunnel.id` and `tunnel.domain`, and set `tunnel.connectTokenSecret` to the Secret of the new token. Those are the Helm settings; on Docker Compose you would change `TUNNEL_ID` and `TUNNEL_DOMAIN` in `.env`.

**Ren:** Anything else before I sync?

**Dalia:** Write down what `setup.skip` is now, then set `setup.skip: false`. Once the first sync succeeds, put your recorded value back and restore automated sync.